`platform_telemetry_destination_workspace_added` is an activity type in the Compliance API feed, `GET /v1/compliance/activities`. It means that a workspace was put on a telemetry destination's workspace list. The effect depends on the type of that list. Under "include", where the destination covers the listed workspaces, it begins receiving the added workspace's spans. Under "exclude", where the destination covers every workspace except the listed ones, it stops receiving those spans.